Showing what saved notes are worth takes a paired test: repeat one task with and without the notes, then compare how many files the agent reads and how large its context grows. The Claude Cookbook applies this to the Claude API's `memory_20250818` tool in its Python context engineering notebook. The follow-up prompt and the 12-turn limit stay fixed, while the storage backend (a `MemoryToolHandler`, the notebook's own class) changes between a fresh instance and the earlier session's. The switch is the `memory_handler` argument of the notebook's helper:

```python
run_research_session(
    S2_TASK,
    memory_handler=empty_memory,  # second run passes memory
    max_turns=12,
    label="memory/s2-without",
)
```